# Filtering the TRES Finance `subTransaction` query

Rollup rules in TRES Finance merge repetitive sub-transactions into aggregated entries, and finding good candidates depends on the filters of the GraphQL `subTransaction` query. The tres-rollup-rules skill in the TRES Finance plugin for Claude Code lists the filter names as verified and tells Claude to use them exactly.

The first family says whose activity is being examined. A wallet is selected with `belongsTo_In: [ID]`, which is an array even when it holds one id. An asset is selected with `asset_In: [ID]`, whose members are asset keys, as in `["ethereum_native"]`, while a whole class of assets uses `asset_AssetClass_In: [ID]`. Direction is expressed as `balanceFactor: Float`, with `-1` for OUTFLOW and `1` for INFLOW.

A second family sets ranges. Amounts take `amount_Gte` and `amount_Lte`, fiat values take `fiatValue_Gte` and `fiatValue_Lte`, and dates take `timestamp_Gte` and `timestamp_Lte`.

A third family describes the nature of the movement. Counterparties are matched through `sender_Identifier_In: [String]` and `recipient_Identifier_In: [String]`. One method is matched through `tx_MethodId: String`, and results can instead be grouped by `tx__method_id`. The sub-transaction type, a FinancialAction, is filtered with `type: String` or `type_In: [String]`, and `groupBy: ["type"]` works as well. Type values in these filters are lowercase, such as `"gas"` or `"reward"`, which is the opposite of the UPPERCASE `subtxType` enum in the rollup rule mutation.

Four boolean switches finish the set: `excludeRollups: true` removes sub-transactions that are already rolled up, `excludeGasFees: true` removes gas and fee sub-transactions, `excludeSpam: true` removes spam, and `internalTransfer: true` keeps internal transfers only.